An allow rule in Claude Code vouches for a shell command but says nothing about which hosts that command names. For that reason, auto mode doesn't let the rule settle the matter when hosts come attached. It sends the command to its classifier model for review, the same model that judges actions no rule covers. The trigger for this extra routing is a command carrying per-command allowed domains.